**Q: I'm a new PM and legal is going to run launch-review on my feature. Is the PRD the only thing it looks at?**

No, it gathers more than that. The launch-review skill in the product-legal plugin of Anthropic's claude-for-legal repository lists five inputs. They are the PRD (from a file, Drive or the launch tracker ticket), a spec or design doc if it is separate, a marketing plan if one exists, the launch date, and the launch tracker ticket if a tracker is connected. The launch date is used to calibrate urgency. When Jira or Linear is connected through MCP (Model Context Protocol), the skill also has Claude pull the ticket history, because earlier comments often hold context that the PRD doesn't capture.